A Slack bot backed by Claude Managed Agents cannot wait for the agent to finish before it answers Slack's request. In Anthropic's Slack quickstart (`managed-agents/slack` in claude-quickstarts), the bridge checks the signature, drops duplicates by `event_id`, starts the session by calling `kickoffAgentSession()` with no await, and sends back a 204 right away. The reason for this order is that Slack resends every event that fails to get a 2xx within 3 seconds, a limit the quickstart's skill.md calls Slack's 3-second ack window.